**UserPromptSubmit and SubagentStop compared**

Two Claude Code hook events act at opposite points of a piece of work. The hook-development skill in Anthropic's plugin-dev toolkit lists both among the events that support prompt-based hooks, in which an LLM evaluates the situation rather than a bash script.

| | UserPromptSubmit | SubagentStop |
|---|---|---|
| Fires when | The user submits a prompt | A subagent considers stopping |
| Purpose | Add context, validate, or block prompts | Ensure the subagent completed its task |
| Event-specific input field | `user_prompt` | `reason` |

SubagentStop is the subagent counterpart of the Stop hook, and the two share the `reason` field. UserPromptSubmit works on the text the user typed. The skill's example for it watches for security topics:

```json
{
  "UserPromptSubmit": [
    {
      "matcher": "*",
      "hooks": [
        {
          "type": "prompt",
          "prompt": "Check if prompt requires security guidance. If discussing auth, permissions, or API security, return relevant warnings."
        }
      ]
    }
  ]
}
```

What the two have in common is the base input. Like every hook, each receives JSON on stdin containing `session_id`, `transcript_path`, `cwd`, `permission_mode` (with the value "ask" or "allow"), and `hook_event_name`.

Tool-related fields belong to other events: `tool_name`, `tool_input`, and `tool_result` are listed for PreToolUse and PostToolUse. Inside a hook's prompt text, input fields are reached through variables, so `$USER_PROMPT` refers to the submitted prompt, while `$TOOL_INPUT` and `$TOOL_RESULT` refer to a tool's input and result.